`/clips/{clipId}/collaborators` is the Zoom Clips API path for a clip's collaborators, and it supports two operations according to the Clips reference in the partner-built Zoom plugin for Claude. A GET request gets the collaborators of a clip (operation ID `GetClipCollaborators`, under the Clips tag). A DELETE request removes the collaborator from a clip (operation ID `DeleteCollaborator`, under the Collaborator tag).

```
GET    /clips/{clipId}/collaborators
DELETE /clips/{clipId}/collaborators
```